An application written in Go or Swift may see prompt cache misses on the Claude API even though its conversation data looks unchanged. These languages are among those that randomize key order when converting to JSON, so the same data can be serialized differently between calls, and prompt caching demands an exact match. The place to check is the keys inside `tool_use` content blocks, which must come out in the same order on every request.